`initialPrompt` is a frontmatter field in a Claude Code subagent definition whose text is auto-submitted as the first user turn when the agent runs as the main session agent, via `--agent` or the `agent` setting. Commands and skills in the text are processed. If the user also provides a prompt, `initialPrompt` is prepended to it. Plugin subagents ignore the field.

```yaml
---
name: repo-auditor
description: Audits a large repository and reports what it finds
initialPrompt: Audit this repository and report what you find.
---
```